"It says there's no room, but I only added one container." The developer of a science museum's exhibit-inventory assistant is puzzled by the log from a credential change.

Her setup is an MCP tunnel for Claude Enterprise on Docker Compose. Replacing the connect token, which the tunnel client reads at startup, means briefly running a second tunnel client beside the old one. A tunnel has a tunnel client limit, and it must be below that limit for the switch. Her second client logged `at capacity`.

Recovery happens in the same shell as the switch, where `$NEW` identifies the second client:

```bash
docker logs "$NEW"
docker rm -f "$NEW"
```

To correct the cause, she follows the guidance titled "The tunnel is at capacity". If she can't finish that immediately, she stores the old token in `data/connect-token` again. Once it's corrected, she restarts the switch at **Store the new token**.